**Q: If I set `sandbox` in my Claude Code settings, everything Claude Code does is sandboxed, right? File reads, web fetches, hooks, the lot?**

A: No. The `sandbox` property in Claude Code settings only applies to the `Bash` tool. It does not apply to other tools, and the README for the settings examples in the anthropics/claude-code repository names Read, Write, WebSearch, WebFetch and MCPs among them. Hooks and internal commands also fall outside it. So file reads through the Read tool, fetches through WebFetch and any hooks you have defined are not covered by `sandbox`.